**Q:** I allowed my database host in Claude Code's sandbox, but the tests Claude runs still can't connect to it. Did I mess up the allowed list?

**A:** Your list may be fine, and the database driver is a likely cause. With Bash sandboxing on, the operating system blocks a sandboxed command's direct network connections by default. The command has to go through the sandbox network proxy on your computer, which checks each host against your allowed and denied domains.

Most database drivers ignore the proxy's environment variables, such as `HTTPS_PROXY`. A driver that ignores them fails to connect from a sandboxed command, even to a host that you allowed. Allowing the host affects what the proxy lets through, and that doesn't help a driver that never uses the proxy.